**Minimum retention period and month length (Claude Enterprise)**

The minimum custom data retention period on a Claude Enterprise plan is 30 days. A retention period is the time for which Claude stores chat and project data after its last observed activity, and an organization cannot set it below that floor. When a period is expressed in months, each month is counted as 30 days. A three-month retention period therefore equals 90 days.